**Finding the sign-ups that have sat untouched longest**

To decide whom to nudge first, Dele, an enablement lead at a bank's marketing department, downloads all course records and re-sorts them by hand so the stalest ones come first. The Claude API's List Academy Enrollments endpoint, which lists members' progress in Claude Academy courses, can sort for him.

The `order_by` parameter picks the timestamp: `created_at`, the default, or `updated_at`. The `order` parameter picks the direction: `asc`, or `desc`, which is the default and puts the newest first. Enrollments with the same timestamp are sorted by `id`. For the least recently updated first, he sends:

```bash
curl "https://api.anthropic.com/v1/organizations/academy/enrollments?order_by=updated_at&order=asc" \
    -H 'anthropic-version: 2026-10-21' \
    -H "Authorization: Bearer $ANTHROPIC_API_KEY"
```

He needs an Admin API key with the `read:academy` scope. The endpoint is for Claude Enterprise organizations only, excluding Claude Platform (Claude Console) organizations and those with HIPAA readiness enabled.